**A buggy custom tool shouldn't take down a Managed Agents client**

Say a custom tool hits a `KeyError`, or returns an empty string. In either case the Python reference loop for Claude Managed Agents (beta; Python 3.11+, `anthropic` 2.19.0+) still sends the session an answer and keeps going. A `try/except Exception` around `await call_tool(call.name, call.input)`, the developer's tool function, turns the crash into text of the form `Tool failed: {error}` and sets `is_error` to True. An empty return is padded:

```python
"content": [{"type": "text", "text": text or "(no output)"}],
```

Both outcomes travel in a `user.custom_tool_result` event.